Mei runs a subtitle-translation service on the Claude API and wants to time a leaner prompt against the current one. Her co-founder asks what the experiment will cost, and she is tempted to guess a round number. A better figure needs two inputs, and neither requires a billed request. The first is token counts. Her application's logs hold the `usage` object of each call, and if there were no logs, she could derive counts from the code that builds the requests. The second is the current published Claude API pricing, fetched before any dollar figure is stated. She prices the token counts for the planned requests at those rates. The result need not be exact: a first figure marked "estimated" is acceptable for seeking approval before the run.